**Message Batch: price and trade-off**

A Message Batch is a group of requests that an app sends to the Claude API together instead of one at a time. Every request inside the batch costs 50% less than a standard request. The discount comes with two trade-offs: replies can take up to 24 hours to arrive, and they are returned in any order rather than the order in which they were sent. The Message Batches API works on the Claude API, Claude Platform on AWS, and Claude Models on Google Cloud (Anthropic managed).